Authentication during programmatic token rotation relies on Workload Identity Federation, so the setup component of a Claude Platform MCP tunnel (research preview, Docker Compose) has no API token for you to revoke. What it does need is your federation rule ID (`fdrl_...`), your organization ID and a fresh OIDC JWT; the install-time JWT will have expired. Export them as `ANTHROPIC_FEDERATION_RULE_ID`, `ANTHROPIC_ORGANIZATION_ID` and `ANTHROPIC_IDENTITY_TOKEN`, in that order of correspondence.